**Chasing a pending EFS approval**

*Still waiting to hear whether our whole-application profile is approved for Enterprise Frontier Safeguards. Who do I nudge? I'm honestly not sure we even have a named contact at Anthropic.*

Your Anthropic account team is the place to go. They take both the original Enterprise Frontier Safeguards (EFS) approval request for the user profile and any follow-up on it. If it turns out that you don't have an account team, contact the Anthropic sales team at https://claude.com/contact-sales.

While you wait, hold back real traffic. On Claude Platform, test requests for a whole-application setup come after the approval, and real traffic comes after the test requests.